**Chat framework plus managed session**

A chat framework and a managed session each own half of a complete chat application on Claude Managed Agents (beta). The framework, such as Vercel's Chat SDK, assistant-ui or CopilotKit, renders the chat surface and displays the events it receives. The session, a running agent instance within an environment, works server-side: it runs the agent loop, holds the transcript, executes tools in a sandbox and streams events to the front end.